**`web_fetch_tool_result_error` codes (Claude Messages API)**

`web_fetch_tool_result_error` is the error form of a `web_fetch_tool_result` block's `content`, used instead of a `web_fetch_result`. In the Claude Messages API its `error_code` is one of ten values:

- `invalid_tool_input`
- `url_too_long`
- `url_not_allowed`
- `url_not_in_prior_context`
- `url_not_accessible`
- `unsupported_content_type`
- `too_many_requests`
- `max_uses_exceeded`
- `unavailable`
- `content_too_large`

```json
{"type": "web_fetch_tool_result_error", "error_code": "url_not_accessible"}
```